Delegation added cost without adding accuracy in two search tests that Anthropic ran on Claude Platform models. An orchestrator (a model handing work to a worker model) using a Claude Sonnet 5 worker on DeepWideSearch was matched at 29% lower cost by one model at `low` effort. The orchestrator configuration measured on the full BrowseComp set, which is the harder set, had its accuracy reached at 22% to 30% lower cost. In both cases the solo model was Claude Fable 5.